The platform team behind a hotel booking product already stores its database passwords and partner tokens in HashiCorp Vault. The team is now adding agents that call partner tools, and it would like those agents' credentials to live in the same system as everything else.

A self-hosted Claude Managed Agents server supports this through its secret manager option. The server keeps vault credentials, the stored credentials that agents use, in an external secret manager. Four are supported:

* AWS Secrets Manager
* Google Cloud Secret Manager
* HashiCorp Vault
* Azure Key Vault

Since HashiCorp Vault is on that list, the booking team can have its server keep the agents' vault credentials there. A sister team whose secrets sit in Azure Key Vault, AWS Secrets Manager or Google Cloud Secret Manager has the same option with its own system.